**Q: I'm fairly new to programming and a friend told me to try the Explanatory Output Style plugin in Claude Code so I'd pick things up as I go. What does it actually ask Claude to do?**

When the plugin is enabled, it automatically adds instructions at the start of each session. Those instructions encourage Claude to do three things:

1. Provide educational insights about implementation choices.
2. Explain codebase patterns and decisions.
3. Balance task completion with learning opportunities.

The third item means that finishing the task and offering chances to learn are both part of what Claude is asked to weigh. The plugin comes from Anthropic's `anthropics/claude-plugins-official` repository, and its README warns that the added instructions and output cost tokens.